The Risk Assessment is one of the synthesis parts written in Task 5 (Report Assembly) of the initiating-coverage skill, which belongs to the equity-research vertical plugin in Anthropic's `anthropics/financial-services` GitHub repository. It runs 600-900 words, and its material is pulled from the company research document produced earlier in Task 1. The skill asks for 8-12 risks in total, organized into 4 categories, with each risk described in 50-100 words.